A paralegal at a beverage group is entering a trademark that the holding company registered but the soft drinks team uses daily. Asked twice about ownership, he wonders which name goes where. The portfolio skill in the ip-legal plugin of Anthropic's claude-for-legal repository asks two separate questions during `/ip-legal:portfolio --add`.

The record owner is the registered entity name. The skill asks for it because the record owner matters for §8 filings (the Declaration of Use on a US trademark) and for assignments. The business owner is who the asset matters to, such as a product line or brand manager. The register, `portfolio.yaml`, keeps them in different fields:

```yaml
    owner: "[Record owner — registered entity name]"
    business_owner: "[email or team]"
```

He enters the holding company as `owner` and the soft drinks team as `business_owner`.